**Reacting when a participant's video turns on or off**

A remote participant in a Zoom Video SDK session on Windows can change video status after joining, so subscribing at join time is not the only step. The Zoom plugin's `video-sdk/windows` skill has the application re-subscribe to each affected user's video when that change is reported, leaving out the local user returned by `sdk->getSessionInfo()->getMyself()`.

```cpp
if (user != myself) {
    // Re-subscribe when video status changes
    SubscribeToUser(user);
}
```

`SubscribeToUser` is the application's helper for attaching a user's video canvas to a window. The callback that hosts this check, once per listed user, is `onUserVideoStatusChanged(IZoomVideoSDKVideoHelper*, IVideoSDKVector<IZoomVideoSDKUser*>* userList)`.